Kwame volunteers as the programmer for a community food bank, and he is drafting instructions for a task that Claude will repeat over many rounds. His first draft reads "improve the inventory script." He suspects it is too loose but is unsure what to add.

The listing for the Ralph Loop plugin advises writing prompts with explicit completion criteria and success metrics for best results. The plugin sends the same prompt on every iteration, and the loop runs until Claude outputs the completion promise, the text that marks the task as finished, or hits the iteration limit. Kwame's revision states what finished means and how it is measured:

```
/ralph-loop "Fix the inventory script so that all tests pass. Output DONE when no test fails." --max-iterations 10 --completion-promise "DONE"
```

His prompt now contains a completion criterion and a measurable result.